**I'd love for my Claude Code cloud sessions to run commands on my desktop machine, but I can't work out what to switch on. Is it a single toggle?**

Two settings in sequence are involved. First, "Let your phone and claude.ai start sessions here" has to be on, because the second setting depends on it. Then turn on "Let cloud sessions run commands here in auto mode" in the Claude desktop app and confirm. Anthropic described these steps in its November 30, 2026 changelog entry, when the feature was in research preview on Pro, Max, and Ultra plans for macOS and Linux. In auto mode, cloud sessions run commands on your computer without asking each time, and Anthropic warns that this mode doesn't guarantee safety.